An image or document given by URL in a Claude Messages API request can fail to download in a way that a plain retry is unlikely to cure. The request then ends in a 400 whose `paths` identifies the blocks involved. Each of those blocks needs a corrected URL, a different way of supplying its content, or removal before the request is sent again. This error is named `media_download_failed`.